`switch_tab`, `close_tab`, and `new_tab` are browser use tool (`browser_toolset_20260801`) members whose success messages are written by the Claude API rather than by your application. The first two take the identifier from the call's `input.tab_id`. The third takes its identifier and URL from the entry marked `active: true` in the returned `browser_state` tab report.

```text
switch_tab:  Switched to tab {tab_id}
close_tab:   Closed tab {tab_id}
new_tab:     Created new tab with tab_id: {tab_id}, URL: {url}. It is now the current tab.
```